# Configuration review: built-in tool settings for Claude Desktop v19.9903.0 (3P)

An administrator of a third-party (3P) deployment submitted these settings ahead of v19.9903.0 (2026-12-10). `disabledBuiltinTools` is the list of built-in tools to turn off.

| Setting | Submitted value |
|---|---|
| `disabledBuiltinTools` | `mcp__memory`, and a `WebFetch` entry covering only Code |
| `coworkEgressAllowedHosts` | `*` |
| `builtinBrowserDefaultDomainPolicy` | `block` |

**`mcp__memory`.** The note says this was added to block an MCP server named `memory`. As of this release, the entry turned off Claude's memory outside Code, and an older entry written for that server did so too. Confirm that this is wanted.

**The `WebFetch` entry.** Entries for `WebSearch` or `WebFetch` could newly cover only Code, or everything except Code. At least one plain entry has to remain in the list; otherwise older versions turn off every built-in tool. Recheck this if `mcp__memory` is deleted.

**Code Mode.** This experimental feature arrived on managed installs for people who turn it on in `settings.json`, if `coworkEgressAllowedHosts` is `*` and folders and built-in tools aren't limited. Adding `REPL` to `disabledBuiltinTools` keeps it off.

**Browser domains.** `builtinBrowserBlockedDomains` began applying under the `block` policy too. Any site that the organization allows but Claude can't open should come off the blocked list.

**A missing key.** Web search through the organization's own search provider started running without asking in Cowork and Chat. Setting `WebSearch` to `ask` in `builtinToolPolicy` keeps the question.